Why would a build keep running after Claude has been told that its tool call is over? On the Claude Messages API, async tools let an application answer a slow call with a `running` result and perform the work itself, outside the API. Nothing written into `messages` reaches that work. Cancelling therefore takes two actions. The application halts the build in its own code, and it records the end of the call for Claude. The second action, and only that one, is what a `failed` result accomplishes.